**Setting the Web Fetch allowlist on a gateway or an older app**

An administrator who lists permitted hosts for Web Fetch in Claude Desktop on third-party (3P) normally sets `allowedEgressHosts`. That name doesn't apply everywhere. On a Claude apps gateway, or on devices running a Claude Desktop version older than 19.28495.0, the same egress allowlist goes under its earlier key name, `coworkEgressAllowedHosts`. For example:

```json
{ "coworkEgressAllowedHosts": ["docs.example.com", "*.example.corp"] }
```